**Decision Guide: Does the Kpler Connector for Claude Fit Your Work?**

The Kpler MCP (Model Context Protocol) connector, offered as a plugin in the Claude marketplace, connects Claude to Kpler's maritime and commodities intelligence. Four questions help decide whether it fits.

**Do you already work in Kpler?** The listing says the connector is built for analysts, traders, compliance officers, and operators who already use Kpler day-to-day. People in those roles who are regular Kpler users are its stated audience.

**Would you rather ask than code?** With the connector, a question about Kpler data goes to Claude in plain English. Writing API calls or SQL is the step it replaces.

**Does your work involve compliance or vessel risk?** Two tools address that subject: `kpler_get_compliance_screening` and `kpler_get_vessel_risks`.

**Do you follow congestion, fleets or freight?** The connector's tools on these topics include eight entries:

| Topic | Tools |
|---|---|
| Congestion | `kpler_get_congestion_series`, `kpler_get_congestion_vessels` |
| Fleet development | `kpler_get_fleet_development_series`, `kpler_get_fleet_development_vessels` |
| Fleet utilization | `kpler_get_fleet_utilization_series`, `kpler_get_fleet_utilization_vessels` |
| Freight | `kpler_get_freight_fixtures`, `kpler_get_freight_metrics_series_alt` |

One limit applies whatever the answers above. A task that requires changing records in Kpler falls outside the connector, because it is read-only and cannot modify data in Kpler's systems.